"User sign-ins (non-interactive)," found under "Sign-in logs" in the Microsoft Entra admin center, helps an admin work out why employees are signed out of Claude for Intune, the managed Claude app for iOS on Enterprise plans. Filter the log by the application "Claude for Intune (Public)." A failed entry for the resource "Microsoft Mobile Application Management" points to admin consent or a Conditional Access policy. When all entries show success, the Intune app-protection policy is the thing to check.